Sessions that went silent on your phone or at claude.ai/code after you hit Ctrl+C on the Claude Code Remote Control server usually aren't gone. They escape archiving unless a second server was running in the same directory or you launched this one with `--no-create-session-in-dir`. Recovery happens in that same directory, and you have three choices. Pass `--session-id <id>` to revive one specific session, pass `--continue` to revive the session the server started with, or pass neither flag to serve your sessions again. All three are forms of the `claude remote-control` command.